Before upgrading the SDK or the `ant` CLI, a team that uses the Plugins API in Claude Enterprise should check any code comparing `content_scan.reason` strings. Certain releases send a beta header unprompted, and requests carrying it get hyphenated values such as `credential-exposure`. Moving to a release that omits the header yields the underscore form, `credential_exposure`. The header responsible is `anthropic-beta: ce-plugins-2026-09-01`.